**Q: RelativityOne users and groups via Claude's Relativity plugin: which tools?**

Six of the 24 tools in the Relativity plugin for Claude cover users and groups in RelativityOne. Two are plain listings: `relone_list_users` and `relone_list_groups`. Another two change group membership: `relone_add_user_to_group` and `relone_remove_user_from_group`. The last pair has similar names with the nouns in opposite order, `relone_list_user_groups` and `relone_list_group_users`. Going by those names, the first concerns a user's groups and the second concerns a group's users. Governing access is one of the four RelativityOne tasks named on the plugin's Claude marketplace listing.